**SEP-2567 and the Playwright MCP report**

SEP-2567, the proposal created 2026-03-11 to remove sessions from the Model Context Protocol (MCP), cites issue microsoft/playwright-mcp#1045 from September 2025. In that issue, the Playwright MCP server author reported that both ChatGPT and Claude.ai closed the MCP session after each tool call. Closing the session dropped the server's browser state. The proposal noted that, by its own writing, Claude.ai had recently stopped creating a fresh session per tool call.